`networkPolicy.egress.anthropic` takes a `port` and a `cidrs` list in the Helm chart for a Claude Enterprise MCP tunnel. For an install that uses a forward proxy together with the chart's egress policy, fill it with the forward proxy's port and IP ranges. An install that doesn't use the egress policy omits `networkPolicy` from its forward proxy values altogether.

```yaml
networkPolicy:
  egress:
    enabled: true
    anthropic: {port: 3128, cidrs: [10.20.0.15/32]}
```